**Does signing in through the `ant` CLI fill in `ANTHROPIC_API_KEY` for me? An old shell script of ours reads that variable to call the Claude API.**

It won't help that script. `ant auth login` stores an OAuth profile on disk, with a short-lived token in place of a static key. Later `ant` commands pick the profile up automatically, and so do Anthropic SDK calls, which is why a bare client with no arguments works after login:

```python
client = Anthropic()
```

Code that reads `ANTHROPIC_API_KEY` directly bypasses that profile lookup, so it does not work from the login. Either move the script's calls to `ant` or an SDK client, or give the script an actual API key. Be aware that an exported key also outranks your profile for `ant` and SDK calls in the same shell.